**Is offering Enterprise Frontier Safeguards to our customers GA? And what terms cover it?**

It isn't generally available. Offering Enterprise Frontier Safeguards (EFS) to the customers you serve Claude to is a beta capability. EFS lets eligible customers use supported Claude models while their safety data stays in a bucket that you or they hold. You get this beta under the agreement your company has with Anthropic. Examples of such an agreement are the Commercial Terms of Service (https://www.anthropic.com/legal/commercial-terms) and the Service Specific Terms (https://www.anthropic.com/legal/service-specific-terms). Your company also needs Anthropic's approval before it can offer EFS.